**Q: A Claude request that passes on the first-party API gets a 400 on Amazon Bedrock, and every feature in it is marked GA. Which fields should I suspect?**

Start with two. The first is a top-level `cache_control`, which turns on automatic prompt caching. Bedrock's `bedrock-runtime` endpoint returns a 400 for it, and the fix is to use explicit cache breakpoints there.

The second is `eager_input_streaming`, the field for fine-grained tool streaming. The docs list it for all models on Bedrock, yet older deployments have returned a 400 on it: Claude Opus 4.5 and 4.6, Sonnet 4.0 and 4.5, and Haiku 4.5.

Both features are indeed GA on all five platforms (Claude API, Claude Platform on AWS, Bedrock, Vertex AI, Microsoft Foundry). These errors are Bedrock exceptions tied to the endpoint or the deployment.